**`_state.json`, `results.jsonl`, `summary.json` and traces: four data shapes**

`_state.json`, `results.jsonl`, `summary.json` and `traces/<id>_rep<k>.json` are the four kinds of data kept by a `/claude-api hillclimb` loop, which improves a Claude-powered app by rerunning a fixed eval after each change. The first holds loop state and report configuration. The second has one row per case per rep (repetition). The third is an optional header for one variant, meaning the baseline or a round's version. Each trace file is the verbatim transcript of one rep of one case. In the default layout the file and field names are an exact contract, because the report generator reads them directly.